On Monday Lena fixes bugs in the API package, and on Tuesday she moves to the frontend. Every morning she opens her settings file and rewrites the list of instruction files Claude should ignore, so that only that day's package is left.

She is using Claude Code's `claudeMdExcludes` setting, which skips matching `CLAUDE.md` files so they never load, for something it wasn't built for. The exclusion list is static. It suits directories you never touch and is not a per-task switch.

To change focus from day to day, Lena should start Claude from the package's directory and leave the exclusions alone. Launching `claude` in `packages/api/` loads that package's `CLAUDE.md` and the root one, with nothing from `packages/web/` in context. On Tuesday she launches from `packages/web/`. A session started in a subdirectory has file access to that subtree only, until she grants more.